**UID `65532` in the MCP tunnel stack**

`65532` is the non-root user ID under which the containers run in the Docker Compose deployment of MCP tunnels for Claude Platform (research preview). Since write access to `data/` is required, the programmatic-access install hands ownership of that folder to the same UID while laying out the deployment directory:

```bash
mkdir -p mcp-tunnel/{config,data}
cd mcp-tunnel
sudo chown 65532:65532 data
```

Only `data` changes owner here; `config` is created but not passed to `chown`.